**`admin` is my only `ant` profile. How do I drop the elevated access?**

*Fresh machine. I logged in once with `--scope "org:admin"` for Anthropic's Admin API, and now there's nothing to switch back to.*

Start with `unset ANTHROPIC_AUTH_TOKEN`. The usual next step is `ant profile activate` with the profile that `ant profile list` marked `*` before the login, or with another profile if none or `admin` was marked. With no other profile available, log out instead:

```bash
unset ANTHROPIC_AUTH_TOKEN
env -u ANTHROPIC_BASE_URL ant auth logout --all
```

Be aware that `logout --all` removes every profile and credential, so reserve it for this situation. If you unset `ANTHROPIC_BASE_URL` for the admin session, set it again afterwards or close the shell; until then its calls skip that proxy or gateway.